# What "Login expired" means in Claude Code

After you sign in to Claude Code with claude.ai, Claude Code keeps a saved login and renews it through an OAuth service, using a stored credential called a refresh token. When Claude Code attempts a renewal and the OAuth service rejects that refresh token, the login has expired. Model requests then stop, unless another saved credential takes over, and the session shows:

```text
Login expired · Please run /login
```

An alternative wording, `Login expired · Sign in again to continue`, describes the same condition. In both cases the remedy is to run `/login` and sign in again.

Programs see different text. In non-interactive mode, which is `claude` run with the `-p` flag, and in the Agent SDK, the message begins like this:

```text
Failed to authenticate: OAuth session expired and could not be refreshed
```

The structured error code attached to it is `authentication_failed`.

Two circumstances change what appears on screen:

- **The login hit its time limit.** On Claude Code v2.1.318 or later, both the `/login` message and the non-interactive message say `reached its time limit` instead when this is the cause.
- **The account is suspended.** If renewal fails because the account itself is suspended, Claude Code doesn't report `Login expired` at all. It shows the "Your account is on hold" error in its place.

A `Login expired` message that ends with `or re-authenticate your Anthropic profile` belongs to a separate error, "Anthropic profile login expired", and should be looked up under that name.